The capacity planner at a furniture-moving company asks how much text each regional office runs through Claude, measured in tokens. The developer's existing job only reports money: it requests cost by claude.ai project and by `cost_code`, a project tag that labels each project with its office's code.

Almost nothing has to be rewritten. The Usage and Cost Analytics API has a usage endpoint beside the cost one, and it takes the same parameters, so the dates and group-by values carry over unchanged. What changes is the parsing: each row holds `usage` where a cost row holds `cost` (`Usage` and `Cost` in the C# and Go SDKs). One request can cover up to 31 days.

Breaking usage down by project or project tag is a beta capability, available only to Claude Enterprise organizations that have access to project tags.